**Claude Mythos Preview and adaptive thinking availability**

Claude Mythos Preview is absent from the adaptive thinking model lists of Claude Models on Google Cloud (Google managed), Microsoft Foundry (hosted on Anthropic) and Microsoft Foundry (hosted on Azure). Adaptive thinking is the feature in which Claude decides for each request whether to think and how much. The Claude API does list Claude Mythos Preview for it, through both the Messages API and Managed Agents.